Pasting credentials straight into terminal commands is the habit that a developer on a florist's delivery-routing agent wants to drop. The Kubernetes install of self-hosted Claude Managed Agents passes them through a temporary file:

```bash
cat > secrets.env <<EOF
PG_PASSWORD=$(openssl rand -hex 32)
UPSTREAM_KEY=sk-ant-...
EOF
chmod 600 secrets.env
```

She opens `secrets.env` in an editor and replaces the placeholder `sk-ant-...` with her Claude API key, which the server uses for model calls. Once the `cma-server` namespace exists, she loads both values into Secrets:

```bash
source secrets.env
kubectl -n cma-server create secret generic cma-server-db --from-env-file=/dev/stdin <<EOF
PGPASSWORD=$PG_PASSWORD
EOF
kubectl -n cma-server create secret generic cma-server-upstream --from-env-file=/dev/stdin <<EOF
ANTHROPIC_API_KEY=$UPSTREAM_KEY
EOF
```

The names change on the way in: `PG_PASSWORD` becomes `PGPASSWORD`, and `UPSTREAM_KEY` becomes `ANTHROPIC_API_KEY`. She then deletes `secrets.env`, and the `cma-server-db` Secret keeps the database password.